**My regex is valid and passes all my tests. Why `Unsupported regex feature in pattern field: ...`?**

*Claude API, tool with `strict: true`. The pattern is `^(\w+)-\1$`.*

A valid regex can still use a feature that strict mode can't compile, and that is what this error reports about a strict tool's `pattern`. Examples of such features are a backreference, a word boundary, and a large `{n,m}` range. In your pattern, `\1` is a backreference.

The fix is to simplify the pattern. Here that means removing the backreference, for example by using `^\w+-\w+$`, which no longer requires the two halves to match. Lookaheads, lookbehinds and syntax errors produce a different message, `Invalid regex in pattern field: ...`.